After several failed turns in Auto mode, Diego flips the mode of his open Code session so that he approves each action himself. The errors continue. A colleague suggests having Claude only plan, and that fails as well. They use Claude Desktop on third-party (3P), and the company's LLM gateway rejects requests for the provider's Auto mode review.

Switching to **Manual** mode in a Code session where turns already failed may not stop the failures, because that session keeps sending the review's `anthropic-beta` value. Diego should start a new session in **Manual** mode instead, though new **Manual** sessions also ask for the review after the built-in safety check ends when Claude can act in a browser or the preview pane. **Plan** mode is no escape: while Auto mode is available, Code sessions in **Plan** mode ask for the review too, and Claude can enter **Plan** mode on its own.